Your claude.ai account acts as its own source of Claude Code plugins, separate from the marketplaces (plugin catalogs) you install from. It delivers every plugin you turn on for the account, plus every plugin your organization turns on for its members. In a terminal session these sync in the background each time you start Claude Code signed in with that account; in Cowork sessions they download when the session starts. Nothing flows back: a plugin installed with `/plugin` or `claude plugin install` stays on that machine and isn't added to the account.